The **Sealed Safety Data storage** bucket, which receives a workspace's encrypted prompts, responses and model reasoning, also starts a timer during Enterprise Frontier Safeguards (beta) setup on Claude Platform. When the first new object shows up under `slab/` or `safeguards-data/slab/`, wait 10 minutes. Send real traffic to the workspace only after that, and keep to test requests with no sensitive data until then.